The Files API handles retrieval of agent output in Claude Managed Agents (beta) as well as uploads. Whatever an agent writes to the sandbox directory `/mnt/session/outputs/` is added to the list of files scoped to that session, and each listed file can be downloaded. The entry appears shortly after the agent finishes writing, which is sometimes a few seconds after the session has gone idle.